**Unreviewed commands or a failed turn in the Claude tab**

Two outcomes in Claude Desktop 19.28495.1 or later can share one cause on an LLM gateway. In the more common one, shell commands in a Claude tab session in **Manual** mode run unreviewed, because the session resent its request and dropped the ask for a safety review. In the other, the turn fails, which follows some errors such as `401`. Both happen when the gateway or the model provider behind it refuses the session's request for the provider's review.